**Error handling in `evaluate_end_to_end` (Claude Cookbook RAG guide)**

`evaluate_end_to_end`, the Python function in the Claude Cookbook guide "Retrieval augmented generation" that has Claude grade answers, handles judging failures in two ways. A reply without an `<is_correct>` tag raises `ValueError`, and the fallback checks whether "true" appears anywhere in the lowercased reply. That value is appended to `results`, but `correct_answers`, the count behind accuracy, is not increased. Every other exception during judging records False for the question.

```python
except ValueError as e:
    logging.error(f"Response parsing error: {e}")
    is_correct = "true" in response_text.lower()
    results.append(is_correct)
except Exception as e:
    logging.error(f"Unexpected error: {e}")
    results.append(False)
```